Almost nothing is shared between Louisiana's bar exam and the Uniform Bar Exam, because Louisiana tests civil law. Florida and Virginia, along with several other states, differ in another way: they retain essay days devoted to their own law, held in addition to or in place of the MEE portion of the Uniform Bar Exam. Both observations are made by `bar-prep-questions`, the bar practice skill of the Law Student plugin in Anthropic's claude-for-legal GitHub repository.